**My client-side limiter keeps us well below our per-minute token limits on the Claude API. Forty workers started at the same instant and several got a 429. Is the limiter buggy?**

Not necessarily. Staying under your input tokens per minute (ITPM) and output tokens per minute (OTPM) rate limits doesn't guarantee success, because the Claude API also has ramp limits. A ramp limit caps how fast your organization's token usage on a model can grow, and a sharp increase can return a 429 while you still have ITPM and OTPM headroom. A burst of requests packed into a few seconds can count as that sharp increase. On the Messages API, look for `ramp_limit_exceeded` in `error.details.error_code` to confirm, then stagger the workers' start.